Perspective AI, the Claude marketplace connector for AI-moderated customer interviews, offers three ways for a study to reach people when Claude launches it. The study can go out as a shareable link. It can be embedded in the user's own product. It can also be shared with participants who have been invited.